A token limit, a user message and a model are the three settings in a basic Claude request from Java. The Anthropic Java SDK gathers them through `MessageCreateParams.builder()`, and `build()` closes the chain. Given an `AnthropicClient` named `client`, the finished parameters go to `client.messages().create(params)`, whose result is stored as a `Message`.

```java
MessageCreateParams params = MessageCreateParams.builder()
    .maxTokens(1024L)
    .addUserMessage("Suggest a name for a bakery")
    .model(Model.CLAUDE_OPUS_5_6)
    .build();

Message message = client.messages().create(params);
```